**Q: I'm on the free version of Claude. A friend mentioned temporary chats that stay out of your history. Do I have to upgrade to get those?**

You don't need to upgrade. The feature is called incognito chats: temporary conversations that aren't saved to your chat history or to Claude's memory. Every Claude user has them, whether on the Free, Pro, Max, Ultra, Team, or Enterprise plan. To try one on Free, start a new chat outside of a project and click the ghost icon in the upper right corner of the screen. Incognito mode is currently limited to chats outside of projects, so the icon won't be there if you begin inside a project.